**`VaultCreateParams.Metadata` (Claude Managed Agents, Java SDK, beta)**

`VaultCreateParams.Metadata` holds metadata for a Claude Managed Agents vault, the store of MCP server credentials. In the Anthropic Java SDK, its builder adds an entry with `putAdditionalProperty`, which takes a key and a `JsonValue`. The finished object goes to `.metadata(...)` on the `VaultCreateParams` builder.

```java
import com.anthropic.core.JsonValue;

var vault = client.beta().vaults().create(VaultCreateParams.builder()
    .displayName("Alice")
    .metadata(VaultCreateParams.Metadata.builder()
        .putAdditionalProperty("external_user_id", JsonValue.from("usr_abc123"))
        .build())
    .build());
```

Here the entry records the ID that the application uses for Alice.